You may look for **Permission mode** in a Claude conversation and find it missing. If your message box shows both **Chat** and **Cowork** and you began the conversation in **Chat**, that is expected, since the setting does not exist there. What decides whether Claude asks before a Drive change in that case is the per-tool choice of **Needs approval**, **Always allow**, or **Blocked**, known as the Google Drive connector's **Tool permissions**.